**Q: I already pass my GitHub token when mounting the repo in a Claude Managed Agents session. That should log in the GitHub MCP server too, right?**

No, two separate credentials are involved. The `authorization_token` on the `github_repository` resource is the repository clone token, and it does not authenticate MCP. The GitHub MCP OAuth credential lives in a vault, attached through `vault_ids` when the session is created. In the Python SDK:

```python
import os

session = client.beta.sessions.create(
    agent=agent.id,
    environment_id=env_id,
    vault_ids=[vault_id],  # GitHub MCP OAuth credential
    resources=[{
        "type": "github_repository",
        "url": "https://github.com/owner/repo",
        "authorization_token": os.environ["GITHUB_TOKEN"],  # repo clone token
    }],
)
```

A pull request workflow uses both. Pushing the branch through `bash` relies on `authorization_token`, while the MCP `create_pull_request` tool authenticates through the vault.